A cursor is what a client passes to fetch the next page of results, and on the cost and usage endpoints of the Claude Enterprise Analytics API it works only with the query that issued it. Every follow-up request has to keep the same `products[]`, `group_by[]`, `order_by`, date range, and filters. When one of them differs and the old cursor is still attached, the API answers with a 400 error. A changed query is a new sequence: drop the cursor and request the first page again.